**Surely every Claude model uses the same effort setting out of the box? I swap model names without touching anything else.**

The default varies by model, so a swap can change the level you get. On the Claude API, the effort parameter, which steers how much a model with adaptive thinking decides to think, defaults as follows:

- `high`: Claude Opus 4.8 and Claude Fable 5.2
- `medium`: Claude Opus 5.6, Claude Sonnet 5.6 and Claude Haiku 5.5

Replacing Claude Opus 4.8 with Claude Opus 5.6 while leaving effort unset therefore takes you from `high` to `medium`. Support isn't universal either. A Claude model that is listed with no default effort value does not support the effort parameter at all.